Cached tokens still occupy the context window of a Claude model. A request on the Claude API might show a small number in `input_tokens` and yet fill much of the window, because with prompt caching that field holds only one portion of the input count. The remaining portions appear in the response's `usage` field under two other names, and both count toward the window: `cache_read_input_tokens` and `cache_creation_input_tokens`.